GitHub rotates its keys, and Anthropic picks up the new ones automatically for a GitHub Actions federation issuer, the Workload Identity Federation resource that registers GitHub's token issuer for Claude API access. GitHub's JWKS (its key set) and OIDC discovery document are both public, so the issuer is defined this way in the Claude Console wizard or the Admin API:

```json
{"name": "github-actions", "issuer_url": "https://token.actions.githubusercontent.com", "jwks": {"type": "discovery"}}
```

The `jwks` type shown, `discovery`, selects discovery mode.